**No SDK, plain HTTP: what goes on each EFS storage request?**

*I'm calling the Admin API from a shell script with cURL and usually send `anthropic-version` plus an API key. Is that enough here?*

Customer-owned storage requests for Enterprise Frontier Safeguards (EFS, in beta) need three headers, and the credential is an access token with the `org:admin` scope from an account with the admin role:

```
anthropic-version: 2026-10-21
anthropic-beta: efs-2026-10-01
authorization: Bearer $ANTHROPIC_AUTH_TOKEN
```

Send all three on every request when you set up your Amazon S3 bucket this way. The token is short-lived, so a 401 error means it's time to obtain a new one and store it in `ANTHROPIC_AUTH_TOKEN`.